Cutting the back-and-forth between tools is, in Anthropic's view, the crux of reaching a finished deliverable sooner. Its illustration follows a financial analyst through four steps: gathering comparable company financials from an open workbook and other data sources, assembling a trading comps table in Excel, placing the valuation summary in a pitch deck, and writing a draft email to the MD, or managing director. The analyst never switches tabs or describes the dataset again. The example shows the shared conversation context of Claude for Excel and Claude for PowerPoint.